**Q: Claude Code got my task wrong. How do I tell whether to move to a bigger model or raise the effort?**

Look at how it failed. Lydia Hallie's July 7, 2026 article on Claude Code gives two cases. If Claude had all the pertinent context, clearly tried, and still got it wrong, that is a signal to pick a more capable model. If it went wrong by skipping a file, not running the tests, or bailing on a refactor partway through, pick a higher effort level, since effort controls how much work Claude does on a request. Before changing either setting, the article suggests examining the context you provided, such as whether the prompt was too vague.